Consider a system prompt template that fills in the current time on every call to the Claude API. Each request now begins with slightly different bytes than the one before. The same thing happens if your code lists its tools in a new order or rewrites an earlier message in the history. These changes can cost you cache hits without any notice, because the savings in latency and cost depend on the opening portion of the prompt matching a recent request exactly, byte for byte. That exact match is the condition behind prompt caching.